Exceptions to the Claude Tag order of precedence number three. That order is the channel, workspace, Slack defaults and wider sequence in which Agent Proxy checks Bundles in an Anthropic-hosted environment, stopping at the first match.

- A request let through by an allow entry usually still receives a matching credential from a wider level.
- Read-only entries, which the API can read but not update or delete, can carry a priority that the API doesn't show.
- A channel with channel-only access can't use credentials from its workspace or any wider level.

The Claude Tag API is a beta for Claude Enterprise organizations only.